# Decision guide: should the first MCP tunnel install be removed early?

When you change the certificate option of an MCP tunnel in Claude Enterprise, a second install with the new option replaces the first. The question here is whether the first install comes down before the second is set up, or afterward.

**Ask three questions about the certificate authorities (CAs) on the tunnel.**

1. Does the second install need a CA that isn't on the tunnel yet?
2. Does another install use the tunnel's second CA?
3. Is the first install's CA shared with no other install, added hosts aside?

**All three answers are yes: remove it early.** Begin with the first install's added hosts, if it has any, and remove those. Next, remove the first install itself, working with its own name and in its own directory. As part of that removal, an Owner revokes the first install's CA if nothing else uses it. You then set up the second install. The hosts you took down are added again after the second install passes the tool call test on the setup page, and they use the second install as their first host.

**Any answer is no: leave the first install running.** Skip early removal and set up the second install. Wait for it to pass the tool call test before you move any added hosts or remove the first install. The removal at the end follows the same rules as the early one, with the first install's own name and directory.

On both paths, the Owner's revocation is conditional. A CA that something else still uses stays active, since revoking a CA in use makes requests fail.